A chess-club rankings tool reads tournament results as JSON from its own Model Context Protocol (MCP) server, writes them to a temporary file on disk, reopens that file and uploads it to Claude Platform. The developer dislikes the detour.

The Anthropic Python SDK removes it with `mcp_resource_to_file`, a client-side MCP helper that turns an MCP resource into a file object ready for upload. Its sibling `mcp_resource_to_content` produces a content block for a message, which is a different job. With `mcp_client` as an initialized MCP session and `client` as an `AsyncAnthropic()` instance:

```python
from anthropic.lib.tools.mcp import mcp_resource_to_file

file_resource = await mcp_client.read_resource(
    uri="file:///path/to/data.json",
)
uploaded = await client.files.upload(
    file=mcp_resource_to_file(file_resource),
)
print(uploaded.id)
```

The file's ID is in `uploaded.id`. The helper comes with the `anthropic[mcp]` extra (Python 3.10 or later), and it raises `UnsupportedMCPValueError` for values that the Claude API doesn't support.